# Thinking blocks travel forward but not back

Claude Fable 5.2 always uses adaptive thinking, and a Messages API conversation carries the resulting `thinking` blocks into later requests. Whether a block remains usable depends on which model reads it and on whether the conversation before it has changed.

Compatibility between the two Fable versions runs in one direction. Claude Fable 5.2 can read blocks written by Claude Fable 5.1, so a conversation that begins on `claude-fable-5-1` and continues on `claude-fable-5-2` retains its earlier reasoning. Claude Fable 5.1 cannot read blocks written by Claude Fable 5.2. When a router switch, a client-side retry, or a classifier refusal fallback sends a Claude Fable 5.2 conversation to another model, Claude Fable 5.1 among them, the API discards whatever blocks that model can't read. The request still succeeds, and the discarded input tokens aren't billed. Because the receiving model proceeds without that reasoning, the first turn after the switch can cost more and take longer. Sending the `thinking-binding-controls-2026-08-01` beta header makes the drops visible: each one appears in `input_transformations` with `reason: "model_binding_mismatch"`.

Edits to the conversation are handled more strictly. Every Claude Fable 5.2 request undergoes a prefix check. If `system`, `tools`, or an earlier message changes mid-conversation, the thinking that follows the change becomes invalid, and sending it back produces a 400 error. A conversation begun on Claude Fable 5.1 or Claude Opus 5.5 can continue on Claude Fable 5.2, but it can hit that error if it contains such edits.

The prefix check concerns code that assembles `messages` itself. Where Claude Code, claude.ai, Claude Managed Agents, or the Claude Agent SDK manages the history, nothing changes.